A developer on a real-estate chatbot has just set up credentials for fetching the cases that Anthropic sends for review. No case has arrived yet, so she can't tell whether the setup works.

She can test the Safety Cases API (beta, part of the Compliance API) by listing Safety Cases at `/v1/compliance/review/cases`. On Claude Platform, she sets `ANTHROPIC_ADMIN_KEY` to her Console Admin API key and runs the list call, shown here with the Python SDK:

```python
import os
import anthropic

client = anthropic.Anthropic(api_key=os.environ["ANTHROPIC_ADMIN_KEY"])

cases = client.beta.compliance.review.cases.list(limit=100)
for case in cases:
    print(case.id, case.status.type, case.updated_at)
```

A 200 response means that the key can list Safety Cases, even if the list is empty. The same test and the same meaning apply on Claude Platform on AWS and Claude Models on Google Cloud (Anthropic managed), using each platform's own credentials and base URL.